A language-tutoring service is moving from a stored key to signing in with its cluster's identity token. The developer mounts the token and sets the rule ID, but the Anthropic SDK says that credentials are missing and never attempts the exchange.

Workload Identity Federation through the environment needs three settings when no profile is active. If any one is unset, the SDK reports missing credentials in place of exchanging:

1. `ANTHROPIC_FEDERATION_RULE_ID`, the `fdrl_...` ID of the federation rule.
2. `ANTHROPIC_ORGANIZATION_ID`, the UUID of the Anthropic organization.
3. The identity token, given either as a path in `ANTHROPIC_IDENTITY_TOKEN_FILE` or as the literal JWT in `ANTHROPIC_IDENTITY_TOKEN`.

Here the developer left out the organization ID, which appears on the Organization page in the Claude Console. Setting all three variables resolves the symptom. Configuring a profile is the alternative.